**Questions and answers about BlueFlame AI's Claude-powered platform**

*What does the platform do for customers?*
BlueFlame AI offers investment teams five services: automated processing of deal room documents (the files assembled for a deal), simultaneous comparison of hundreds of companies, portfolio-wide extraction and analysis of KPIs (key performance indicators), generation of tailored investment insights, and comprehensive due diligence automation.

*How does it handle documents that aren't plain text?*
Anthropic's case study of BlueFlame says that Claude's vision capabilities were crucial for analyzing financial documents rich with charts and graphs. The case study does not specify which Claude model version BlueFlame used.

*What do clients require of the output?*
Ed Chu, BlueFlame's CTO, said: "Our clients expect deterministic outcomes—they can't afford randomness in their analysis." For BlueFlame, consistency and reliability were paramount when it chose a model.

*What evidence did BlueFlame give that Claude met that requirement?*
Chu pointed to the company's own tests, in which he said Claude had proven consistently reliable. The claim is his and rests on BlueFlame's testing.

*Has the platform affected BlueFlame's own business?*
Henry Lindemann, COO and co-founder, said it has. "We're able to do something unique in the market," he said, and he credited the capability with driving both the acquisition of new clients and the retention of existing ones. He also presented it as proof that generative AI really works for investment firms.